**Who gets the invoice emails for a Claude Team plan, and can I add our finance inbox myself?**

After each charge on a Claude Team plan purchased directly on the web, Anthropic automatically emails the invoice to your organization's billing email address, or to all of them if there are several. To dig up an older invoice in that mailbox, search for the subject line "Your receipt from Anthropic."

To add the finance inbox, you'll need to contact Anthropic's Support team. The same goes for replacing the current billing email address with another one. An organization owner can also open and download any invoice from the Invoices section of the organization's account, which helps if an email has gone missing.